One airline builds two tools on Claude's Messages API: a gate-side assistant for stranded passengers and a back-office tool that summarizes maintenance notes. Each retries refused requests on another model, and the team is deciding what should happen when the retry's discount is rejected.

Both tools use fallback credit (beta, header `fallback-credit-2026-07-01`), in which the refusal's token goes in `fallback_credit_token` on the retry. The right form depends on what each tool values.

Passengers need a reply more than the airline needs the saving. The gate assistant therefore sends `{"token": token, "mode": "best_effort"}`, and a failed token still produces an answer at the normal price.

The back-office developers would rather learn about every rejection and decide the next step themselves. They keep the plain token string, under which a failed token returns a 400 error that their own code catches and handles.